# The theme-factory skill: an overview

A skill is a folder of instructions, scripts and resources that Claude loads dynamically to do better on a specialized task. One such skill in Anthropic's GitHub repository anthropics/skills is theme-factory, defined in `skills/theme-factory/SKILL.md`. It is a toolkit for styling artifacts with a theme, where an artifact can be a set of slides, a doc, a report or an HTML landing page, among other things. The skill ships with 10 pre-set themes of colors and fonts that can be applied to any artifact, and it can also generate a new theme on the fly.

The purpose the skill states for itself centers on presentations: it exists to apply consistent, professional styling to slide decks. To that end, every theme has three components. The first is a cohesive color palette given as hex codes. The second is a complementary pairing of fonts for headers and body text. The third is a distinct visual identity suitable for different contexts and audiences.

Two locations in the skill hold the themes. The `themes/` directory contains the complete specification of each theme in a file, while `theme-showcase.pdf` presents all 10 pre-set themes visually.

Those 10 themes are named as follows:

1. Ocean Depths
2. Sunset Boulevard
3. Forest Canopy
4. Modern Minimalist
5. Golden Hour
6. Arctic Frost
7. Desert Rose
8. Tech Innovation
9. Botanical Garden
10. Midnight Galaxy